**What a vending route service learned from a 400**

A Go service writes restocking lists for drivers who refill vending machines. Its request struct has always set reasoning to off. After a model change, the morning job produces no lists, and the log shows a 400 `invalid_request_error` from the Claude API:

```text
"thinking.type.disabled" is not supported for this model. Use "thinking.type.adaptive" and to minimize thinking, set "output_config.effort" to "low".
```

This wording identifies a model with thinking always on, which rejects `thinking: {"type": "disabled"}`. The fix is a deletion: leave the field out of the request. In the Go and C# SDKs the field is called `Thinking`, and elsewhere it is `thinking`. With the field omitted, the model runs with adaptive thinking, the mode named `adaptive` in the error. If the lists then cost more or take longer than the team wants, lowering `output_config.effort` addresses that.